Before launching an agent that localizes mobile game menus, a developer wants the cheapest configuration that still gives good results. The plan is to dial down how much work the fast model puts in and count on the stronger model to make up the difference.

That plan needs testing. The Claude API advisor tool (`advisor_20260301`, beta) lets an executor model consult a higher-intelligence advisor model mid-generation, and the effort setting interacts with it: lower effort can make the executor call the advisor less often. Fewer calls mean less of the guidance that the plan depends on.

Compare effort levels on the actual models and the actual localization tasks, running each level once with the advisor tool in `tools` and once without it. Recording the `advisor_message` entries in `usage.iterations` shows how many consults happened in each run.